**Q: My build of our Zoom Meeting SDK app for Windows uses the `\lib`, `\h` and `\bin` folders, so all three have to go in the installer too, right?**

No, only one of them ships. The deployment guide in the Zoom plugin from Anthropic's knowledge-work-plugins repository separates development from release. Development needs files from all three folders: `\lib` holds the link libraries, `\h` holds the header files, and `\bin` holds the runtime DLLs. Of these, deployment or release requires only `\bin`, whose runtime DLLs you copy to your app's directory. The Microsoft Visual C++ runtime libraries are a separate requirement and must also be distributed with the app.